**Q: I set `CLOUD_ML_REGION=global` assuming it serves every Claude model, yet Claude Code returns "model not found" (404). How come?**

Not every model supports global endpoints on Google Cloud's Agent Platform (formerly Vertex AI). Look up your models in Model Garden and check under "Supported features" whether they support global endpoints.

For a model that doesn't, Claude Code gives you two options:

- Specify a model that is supported, using `ANTHROPIC_MODEL` or `ANTHROPIC_DEFAULT_HAIKU_MODEL`.
- Keep the model and set a region or multi-region location for it with that model's `VERTEX_REGION_CLAUDE_*` variable. The variable names are listed in Claude Code's environment variables reference.

Also confirm in Model Garden that the model is Enabled.